**Decision guide: which credential does this Claude Platform management call need?**

An Admin API key is not a universal pass. Before you pick a credential, identify where the organization lives and what you are calling.

**The organization is on Claude Platform on AWS.** Sign the request with your AWS credentials and send it through Amazon's gateway. An Admin API key won't work, and an OAuth token won't either.

**The organization is on Claude Models on Google Cloud (Anthropic managed), and you want reports.** Authenticate with Google Cloud credentials holding `roles/claude.admin`, the single predefined role with the needed permissions, and call the organization-level base URL. This route reaches usage and cost analytics (beta) and the legacy usage report at `GET /v1/organizations/usage_report/messages`. It can't reach a legacy cost report, since the platform has none.

**The organization is Claude Enterprise (claude.ai).** Ask the primary owner to create a scoped key in claude.ai. With matching scopes, that kind of key calls members and invites, usage and cost analytics, and the Enterprise-only set: spend limits, the Claude Enterprise Analytics API, reads of custom roles, and reads and writes of groups and their members. Look under `client.beta.organization` in current SDK releases.

**You are calling `/v1/user_profiles` on the Claude API.** User profiles are records that attribute requests to your end customers, and they form a separate API from the Admin API. Use a Developer API key, or a token scoped `workspace:developer`. Whichever you choose must come from a person or service account whose role is developer or above. These endpoints do not take an Admin API key.